A developer at a furniture workshop has an agent that prints entire cutting-list files with a shell command, and he wants to know whether that output stays in the sandbox or travels with the next request to the model.

It travels. In self-hosted Claude Managed Agents, every model call from the server goes to the inference provider, the service that answers those calls, which is the Claude API unless another is configured. Each call carries the conversation so far, including prompts, tool inputs, and tool results. The command that the agent issued is a tool input, and the printed cutting list is a tool result, so both become part of what the provider receives.

Running the server, database, and sandboxes on the workshop's own machines doesn't change this for content that has entered the conversation.